"Got it", "Almost there" and "Needs re-teaching" are the three sort buckets that the `k12-lesson-plan-creation` skill specifies for science exit tickets. An exit ticket is the single-item task that ends a lesson, and each student response to it is sorted into one of these groups. The skill belongs to Anthropic's GitHub repository anthropics/k12-teacher-skills, and the bucket names appear in its file `references/science.md`.